Every hour, a hobby weather station renders a rainfall plot as a PNG, and its builder wants Claude to summarize it without hosting the picture anywhere. A base64 image source in the Claude API suits this, because the encoded image travels inside the request body.

The source object takes three keys. `type` is the string `"base64"`, `media_type` states the format, such as `"image/png"`, and `data` holds the base64-encoded string. In the Python SDK, with a tiny sample PNG standing in for the plot:

```python
import anthropic

plot_data = "iVBORw0KGgoAAAANSUhEUgAAAAEAAAABCAIAAACQd1PeAAAADElEQVR4nGP4z8AAAAMBAQDJ/pLvAAAAAElFTkSuQmCC"

client = anthropic.Anthropic()
message = client.messages.create(
    model="claude-opus-5-6",
    max_tokens=1024,
    messages=[{
        "role": "user",
        "content": [
            {
                "type": "image",
                "source": {
                    "type": "base64",
                    "media_type": "image/png",
                    "data": plot_data,
                },
            },
            {"type": "text", "text": "Describe this image."},
        ],
    }],
)
```

The builder swaps in the encoded string of each new plot.